**Q: We burned through our tier's monthly cap on the Claude API mid-month. When does it come back, and can I speed that up?**

Once your organization reaches its usage tier's monthly spend cap, Claude API usage pauses until 00:00 UTC on the first day of the next month. If you hit the cap on August 14, for example, access returns on September 1 at 00:00 UTC. The time is in UTC, so convert it to your local zone when telling your team.

You don't have to wait that long. Requesting a higher limit can end the pause sooner, because moving to a higher tier restores access. On Claude Platform on AWS and Claude Models on Google Cloud (Anthropic managed), the way to raise the cap differs.